**Q: I assumed bypass permissions mode silences every private-network prompt from the built-in browser in a Code session. Is that how Claude Desktop 3P works?**

Only under certain conditions. In Claude Desktop 19.28495.1 or later, a Code session on the device stops asking about a site on your private network in two cases: after you select **Allow for this session**, and in bypass permissions mode.

Both cases depend on the address. It must be a private IPv4 address, a single-label name such as `wiki`, or a name with an ending for local networks, such as `.local`, `.internal`, `.lan`, or `.intranet`. A public-looking name like `staging.example.com` doesn't qualify. Neither case counts where your organization has set `mcpPersistentAlwaysAllowEnabled` to `false`.